A developer who has settled on an API-based workflow for a Zoom integration may still need to pick endpoints, follow resource-management patterns, meet OAuth requirements, account for rate limits or debug API errors. The partner-built Zoom plugin for Claude, published in Anthropic's knowledge-work-plugins repository on GitHub, has a Zoom REST API reference skill for those five needs. The file is `skills/rest-api/SKILL.md`, and the skill is named `build-zoom-rest-api-app` (`/build-zoom-rest-api-app`).